**Which RBAC Groups the Claude API cannot rename**

Some RBAC Groups in a Claude Enterprise organization are off limits to API changes: the ones that an identity provider provisioned. The Claude API's Update RBAC Group endpoint normally sets a new group name, but it has no way to rename these groups, since the API cannot modify them. A script that renames groups should therefore leave them out. They are recognizable by their source type, which is `"scim"`. The RBAC Groups API itself is limited to Claude Enterprise organizations.